**What exactly triggers an approval request, and which events do I need to handle?** I'm mapping out every state for a Claude Managed Agents integration before I write any code.

There are two triggers. In Claude Managed Agents (beta), a tool call evaluates to `ask` when its tool is under the `always_ask` permission policy, or when it is under `auto` and the server reaches no determination about it.

The call reaches your application as one of three event types: `agent.tool_use`, `agent.mcp_tool_use` or `agent.custom_tool_use`. Handle all three, and look for `"ask"` in the event's `evaluated_permission` field. Your reply is the same in every case, a `user.tool_confirmation` event that allows or denies the call. In the API, MCP toolsets default to `always_ask`, so MCP calls pause even when you configured no policy.